**So I mounted the Zoom UI Toolkit inside my flexbox layout, and all I get is an empty area, or sometimes a cut-off sliver of the interface. Is the toolkit broken?**

The container is the first suspect. According to the "Common Issues" page in the Zoom plugin's ui-toolkit skill (the Zoom plugin is a partner-built Claude plugin in anthropics/knowledge-work-plugins), a Zoom Video SDK UI Toolkit that renders blank or cropped is commonly caused by a container that has no height. The page notes that this is common in flex layouts, which fits your setup.

Its fix is to give the container element an explicit height. The example it offers is:

```css
height: 100vh
```

Apply that declaration, or another explicit height, to the element that holds the toolkit.